After a client project ships, a web agency's lead developer decides that Claude should still read the site's code on GitHub but no longer change it. The repository needs to go from editable to view-only.

With Claude Tag, a Bundle holds one list of repositories that Claude has write access to and another that it has read-only access to. Both are changed through Update Bundle Repositories, a beta organization endpoint of the Claude API:

```
POST /v1/organizations/claude_tag/bundles/{bundle_id}/repositories
```

To move a repository from one list to the other, the request must send both lists. The developer sends the write-access list without the client's repository and the read-only list with it added. The same rule applies in the other direction, from read-only to write access. A list left out of the request stays unchanged.